Before a request leaves your application with one Claude model set up to consult another, verify that the two models are allowed to work together. The model doing the work (the executor) comes from the request's top-level `model`, and the model it consults (the advisor) comes from `model` in the tool entry. An unsupported combination gets back a `400 invalid_request_error` identifying both models. This validation belongs to the advisor tool, which is in beta on the Claude API, Claude Platform on AWS, and Claude Models on Google Cloud (Anthropic managed).